**How IT teams can deploy the full desktop app**

IT teams that need to distribute one desktop app containing chat, Claude Cowork, and Claude Code can do so with an offline installer, policy templates for mobile device management (MDM), and single sign-on (SSO) on a per-user basis. These are the deployment tools that Anthropic names for Claude Desktop when an organization uses it through AWS, Google Cloud, or Microsoft Foundry. The offering was announced on June 22, 2026, as a beta.